`TitledSingleSelectEnumSchema` is the Model Context Protocol (MCP) schema, in version 2026-07-28, for an `elicitation/create` form field where the user selects one value and every option carries a display title. It requires `type: "string"` and a `oneOf` array of options, each holding a `const` value and a `title` label. The field's own `title`, `description` and `default` are optional.

```ts
interface TitledSingleSelectEnumSchema {
  type: "string";
  title?: string;
  description?: string;
  oneOf: { const: string; title: string }[];
  default?: string;
}
```